Porting an application from the Claude API to Microsoft Foundry, Claude Platform on AWS, or Claude Models on Google Cloud (Google managed or Anthropic managed) leaves the model ID unchanged at `claude-opus-5`. Porting it to Amazon Bedrock does change the ID: there it becomes `anthropic.claude-opus-5`, and on Amazon Bedrock (bedrock-runtime) it becomes `global.anthropic.claude-opus-5`. All three strings identify the same legacy model, Claude Opus 5.